**When Claude Code gets something wrong I just sigh and patch it myself. Is there a better habit?**

Yes: treat the mistake as a bug report against your CLAUDE.md file, the instructions Claude loads at launch. Fixing the output by hand repairs that one result but leaves the file unchanged. Revising CLAUDE.md means the file improves each time something goes wrong.

You don't have to write the rule yourself. Tell Claude directly, "add that to the CLAUDE.md file," and it will write the rule for you. For example, after Claude uses a default export where you wanted a named one, the rule to capture is "Use named exports, not default exports." Keep the file lean while you do this, since Claude follows individual rules less reliably as CLAUDE.md grows longer.